The High-Volume Meeting Platform pattern is recommended by the partner-built Zoom plugin for Claude in four situations. It fits when multiple workers or services create meetings concurrently, and when durable event processing is needed. It also applies when missed webhook events are unacceptable, and when a system needs a "degraded-but-safe" mode during instability at Zoom or on the network.